Unambiguous success criteria is a per-case check in an eval audit. It asks whether two independent domain experts, shown the same output, would agree on pass versus fail. A case meets the standard when they would. An instruction such as "write a good summary" does not, since it admits reasonable disagreement, and scores on such a case reflect the grader's opinion as much as the model's capability.